**Q: Our partner wants a person to read everything Kira flags. As I understand Anthropic's corporate-legal plugin, the tool still saves time in that setup because nobody reads the unflagged contracts. Is that so?**

Yes, that is how the ai-tool-handoff skill in the claude-for-legal repository describes the trust level it calls "full human review of flagged". The bulk-review tool narrows the universe of documents, and a human reads every one it flagged.

The skill illustrates this with numbers: 500 documents narrow to 80 that contain change-of-control clauses, a human reads all 80, and the tool has saved the time of reading the 420 clean ones. Which trust level applies is taken from the practice profile, `~/.claude/plugins/config/claude-for-legal/corporate-legal/CLAUDE.md`.